**Q: We've had Claude Code deployed for a while and never set up a "before" measurement. Have we lost the chance to show its impact?**

You haven't. Anthropic points out that the baseline already exists in your organization's delivery history, recorded in source control and tickets.

Anthropic's impact metrics for Claude Code assess measurable engineering outcomes by comparing throughput, cycle time and review speed against that baseline. They add qualitative measurements on specific bodies of work. So the history of past pull requests and tickets supplies the reference point, and your results with Claude Code are compared to it.